A plugin author who wants to bundle a program with a Claude Code plugin and call it as a bare command from the Bash tool has been able to do so since April 2, 2026. Claude Code 2.1.91 allowed plugins to ship executables for this purpose, and the place for them is under `bin/`.